Pushes, pull requests and environment-gated deployments each give GitHub's identity token a differently shaped `sub` claim: `repo:<owner>/<repo>:ref:refs/heads/<branch>`, `repo:<owner>/<repo>:pull_request` and `repo:<owner>/<repo>:environment:<name>`. A Workload Identity Federation (WIF) rule for the Claude API written for one ending denies a token that carries another. That variation is the most frequent reason, on GitHub's side, for a failed exchange. In the Claude Console's authentication history, such an attempt is listed with the deny reason `match_subject_prefix`.